**I figured any settings change in the Claude Code Discord plugin needs a restart, whether it's the token or the access policy. Is that so?**

Only the token does. The Discord channel plugin's server reads `~/.claude/channels/discord/.env`, which holds the bot token, once at boot. A token change therefore needs a session restart or `/reload-plugins`, and the `/discord:configure` skill tells Claude to say so after saving.

The access policy works differently. Its file, `access.json`, is re-read on every inbound message, so policy changes made through `/discord:access` take effect immediately. Running `/discord:access policy allowlist`, for example, requires no restart.